The choir director's rehearsals run on a community website with Zoom built in. On his older Mac he cannot get the grid of faces, and he cannot share the sheet music from his screen either.

Safari carries version conditions in the Zoom Meeting SDK for Web, as the Zoom plugin for Claude (partner-built, in anthropics/knowledge-work-plugins) records in its browser support reference. Gallery View, which shows 25 videos, requires Safari 17.0+, macOS Sonoma and SDK v2.18.0+. Sending a screen share depends on which of the SDK's two views the site uses: Component View supports it in Safari, while Client View requires Safari 17+ with macOS 14 Sonoma+.

The site's volunteer developer confirms that the site runs SDK v2.18.0 or later, and the director updates to macOS Sonoma and Safari 17, which satisfies both conditions.